"[Retiring] Intuit QuickBooks" is a connector in the Claude marketplace that brings QuickBooks into Claude, and it is being retired. Its listing gives two dates for the retirement. The connector will be removed from the directory on Dec 22, 2026, and it will stop working in January 2027. The short description at the top of the listing opens with the words "Retiring January 2027."